The prompt is past its threshold, yet every tool result is still there: with Claude API context editing (beta, `context-management-2025-06-27`), that outcome can be intentional. Clearing tool results invalidates cached prompt prefixes, so a developer may require a minimum token removal before accepting that cost. If the minimum is 5,000 tokens and only 2,000 are removable, the API skips the `clear_tool_uses_20250919` strategy even though `trigger` was exceeded. No minimum applies unless one is configured, since the option responsible, `clear_at_least`, is unset by default.